**Collecting the documents an agent wrote**

A wedding-planning app asks its agent to save seating charts as files, then asks it to print each chart again in a message so that the backend can scrape the text. That second step is unnecessary.

With Claude Managed Agents (beta), files that the agent wrote to `/mnt/session/outputs/` during a session, meaning one run of the agent, can be listed and downloaded. In the TypeScript SDK, call `client.beta.files.list` with `scope_id` set to the session ID and `betas` set to `["managed-agents-2026-04-01"]`, then fetch each file by ID.

```typescript
const files = await client.beta.files.list({
  scope_id: session.id,
  betas: ["managed-agents-2026-04-01"],
});
for (const f of files.data) {
  if (!f.downloadable) continue;
  const resp = await client.beta.files.download(f.id);
  const buffer = Buffer.from(await resp.arrayBuffer());
}
```

The `downloadable` check is needed because the list also contains the files you mounted. If the list is empty just after `session.status_idle`, retry once or twice.